A dental-supply wholesaler's engineer asks coworkers to paste identifiers into a chat thread whenever Claude needs another add-on in Slack. Typos keep creeping in.

Those identifiers can come from an API. The Plugins API returns an organization's plugin IDs, which are the values that a Claude Tag Bundle (instructions and access attached to Slack channels or workspaces) takes in `plugin_ids`. That list is paginated, so the engineer's code must keep fetching pages to see every ID.

To learn which plugins one Bundle already holds, the call is Get Bundle Plugins in the Claude Tag API, a beta for Claude Enterprise organizations only. It delivers the Bundle's entire list in one response, so a paging loop isn't needed there.

One restriction applies to the lookup: organizations with HIPAA readiness enabled can't use the Plugins API.